MCP tunnels for Claude Enterprise, which link claude.ai to private Model Context Protocol (MCP) servers, are enabled by Anthropic one organization at a time. Nobody inside the organization can switch them on from claude.ai. The organization must be on the Enterprise plan, and certain compliance configurations exclude tunnels altogether. A request to the Anthropic account team is the sole route to access, and it should include the organization ID found under **Organization settings > Organization and access**.